Suppose a team wants a custom skill for a Managed Agents agent on Claude Platform, and that skill does not exist in the Skills API yet. An agent definition refers to a custom skill by its Skills API ID, a value like `"skill_abc123"`, so the skill has to be created first. The request for that step is `POST /v1/skills`, and the operation's name is Create Skill.